**Q: We run two Anthropic organizations. Can both EFS buckets share one Google Cloud project to save on admin work?**

Only if you accept the access that project roles give. With Enterprise Frontier Safeguards (EFS, in beta) customer-owned storage, whoever holds the Viewer role on the project can download objects from every bucket in it. That includes any Transcripts and Safety Case files, which aren't sealed, so a person who downloads them can read them. The Editor and Owner roles go further and can change or delete the objects.

In a shared project, a Viewer added for one organization's work can therefore read the other organization's Transcripts and Safety Case files. Anthropic recommends a dedicated account that holds only this bucket and that no other Anthropic organization has used for customer-owned storage.